**Reading a `write` call from `agent.tool_use` events**

`agent.tool_use` events in a Claude Managed Agents (beta) session log record the tools an agent called, with the tool in `ev.name` and its arguments in `ev.input`. For the `write` tool, `ev.input["file_path"]` holds the destination and `ev.input["content"]` holds the text written. Listing the events and matching on name and path therefore recovers the file, as this Python SDK code does for `proposal.md`.

```python
BETAS = ["managed-agents-2026-04-01"]

proposal = ""
for ev in client.beta.sessions.events.list(session.id, limit=1000, betas=BETAS):
    if (
        ev.type == "agent.tool_use"
        and ev.name == "write"
        and ev.input["file_path"].endswith("proposal.md")
    ):
        proposal = ev.input["content"]
        break
```